**What `processing` asks of you**

`processing` on a plugin version's content scan in Claude Platform's Plugins API means that no result is available yet. If the scan still reads `processing` at the time limit you set for yourself, such as 15 minutes, do not upload the same files again. Check the scan again later, and act on the new result if it has changed. Contact support when the scan is still `processing` after you have reached your time limit several times.